**Why a member can appear more than once among connector requesters in the Claude API**

The same member can show up several times under a Connector Request in the Claude API's beta organization API. This happens when the member asked for the connector again after a decision: every request is listed separately, so the member appears once for each one. An entry in that list records a single member's request for the connector, and it carries no ID of its own. The object that describes such an entry is called `BetaConnectorRequestRequester`.